**We renamed the host for our SPIRE discovery endpoint. What else has to change so Claude API logins keep working?**

One URL has to line up everywhere. With Workload Identity Federation (WIF) in `discovery` mode, Anthropic takes the `iss` claim of a JWT-SVID (the signed identity token SPIRE issues to a workload), matches it against a registered federation issuer, and fetches the JSON Web Key Set (JWKS) through that issuer's discovery document.

Check these after the rename:

* SPIRE Server's `jwt_issuer`, which becomes `iss` in every JWT-SVID it issues
* The OIDC Discovery Provider's `domains` list, which sets the host that serves the discovery document and JWKS
* The issuer URL you registered with Anthropic

The two SPIRE settings must agree on the same URL, and that shared URL is the one you register with Anthropic.